**When a reused GitHub name gets past the Claude Tag rename check**

Deletion or transfer of a repository frees its name. If something you may add has claimed that name, a Claude Tag Bundle accepts it. A claimed name also passes when sent alongside the renamed repository's current name, or when a later list change already stored the new name. The middle name of a twice-renamed repository passes if its stored name was never updated in between. An `owner/*` entry passes once another connected GitHub organization holds the name. These exceptions belong to Update Bundle Repositories in the beta Claude Tag API, available to Claude Enterprise organizations only.